A podcast-hosting company wants episode summaries from Claude and has picked the Google Cloud offering that Anthropic manages. Its Ruby developer reached for `Anthropic::VertexClient`, then noticed that this class is for the Google managed platform.

For Claude Models on Google Cloud (Anthropic managed), the Anthropic Ruby SDK provides `Anthropic::GoogleCloudClient`. This client is in beta. It ships inside the main `anthropic` gem and depends on the `googleauth` gem, which the developer adds with `bundle add googleauth`.

The client also uses a workspace ID, which can be given in code through the `workspace_id:` constructor argument:

```ruby
anthropic = Anthropic::GoogleCloudClient.new(
  workspace_id: "your-workspace-id"
)
```

The other option is to set the `ANTHROPIC_GOOGLE_CLOUD_WORKSPACE_ID` environment variable on the servers that run the summary job.